**Annotated code: a Python preflight check for async tools in Claude Managed Agents**

This plain Python helper uses no SDK. It checks a platform and model pair before an application creates a Claude Managed Agents session with async tools, the beta feature that lets the agent continue working while its tool calls run.

```python
BETA_HEADER = "managed-agents-2026-04-01"

EVERYWHERE = {
    "Claude Fable 5.2", "Claude Fable 5.1", "Claude Fable 5",
    "Claude Opus 5.6", "Claude Opus 5.5", "Claude Opus 5", "Claude Opus 4.8",
    "Claude Sonnet 5.6", "Claude Sonnet 5.5", "Claude Sonnet 5",
    "Claude Haiku 5.5",
}
MYTHOS = {"Claude Mythos 5.2", "Claude Mythos 5.1", "Claude Mythos 5"}

SUPPORTED = {
    "Claude API": EVERYWHERE | MYTHOS,
    "Claude Models on Google Cloud (Anthropic managed)": EVERYWHERE | MYTHOS,
    "Claude Platform on AWS": EVERYWHERE,
}

def supports_async_tools(platform, model_name):
    return model_name in SUPPORTED[platform]
```

`BETA_HEADER` is a single constant with no per-platform branch. Async tools have Beta status on each platform that offers them, so requests need `managed-agents-2026-04-01` in every case.

`EVERYWHERE` holds the eleven models that support the feature on all three platforms. The strings are display names for local lookup. A model from this set passes the check whichever platform is chosen.

The first two entries of `SUPPORTED` use the same expression because the Claude API and Claude Models on Google Cloud (Anthropic managed) have an identical list of 14 models. Claude Platform on AWS gets only the 11, since its list leaves out the three models in `MYTHOS`.

As a result, `supports_async_tools("Claude Platform on AWS", "Claude Mythos 5.1")` returns `False`. An application that needs Claude Mythos 5.2, Claude Mythos 5.1, or Claude Mythos 5 with async tools should target the Claude API or Claude Models on Google Cloud (Anthropic managed).